A paralegal remembers how many days the team had to object on the last subpoena and is about to enter the same number for a new one from a different court.

The subpoena-triage skill in Anthropic's claude-for-legal litigation-legal plugin warns against that shortcut. Objection deadlines often run from the earlier of two dates: the compliance date, or a fixed number of days after service. A subpoena with a near compliance date can therefore leave less time than the remembered number suggests.

The skill tells Claude not to default to a single number without checking the applicable rule and its local variant. Claude uses the deadlines identified in its Step 0 research on the forum's rule, which is FRCP 45 in federal court and the state equivalent otherwise. Counsel should still confirm that the rule is current.